Months ago, someone at an event-ticketing company customized the Helm settings for its agent sandboxes, and that person has since left. The current maintainer must decide which of those settings to change. The company runs self-hosted Claude Managed Agents on Google Kubernetes Engine (GKE) and is moving from the Agent Sandbox `v1alpha1` API to `v1beta1`. GKE already serves both APIs, so step 1 is done.

Step 2 concerns the sandbox values file, `cma-values.yaml`, and asks for two things. If `gke.sandboxAPIVersion` is set, the maintainer removes it. If `image.tag` or `image.references` appears, the maintainer checks that it matches the release that the Claude Managed Agents server runs.

Both tasks apply to each environment's file. A company with several environments goes through every sandbox values file in this way before step 3, which switches each environment with `helm upgrade`.